Tobias administers Claude for a logistics company and has spent twenty minutes hunting for the switch that would let staff label projects with charge codes.

No such switch exists. The feature is project tags, available in beta on Claude Enterprise plans, and it's on automatically for eligible organizations. An Owner gets started by creating a tag.

Eligibility is what Tobias should check. Project tags aren't available to organizations that have any of these:

- a HIPAA configuration
- customer-managed encryption keys (CMEK)
- zero data retention (ZDR), including ZDR for Claude Code
- minimal data retention
- data stored outside the US

They also aren't available to organizations that route Claude Desktop through their own model provider. If his company is on Enterprise and none of those conditions apply, he has nothing to enable.